**Q: I build agents but don't run our infrastructure. Is the server-side setup for workload authorization grants mine to do, and what comes first?**

That part belongs to the operator of your self-hosted Claude Managed Agents server. Workload authorization grants (beta) let the server get an OAuth access token for each agent, and the operator goes through the server setup once per MCP server, so a new MCP server means another pass. The opening step happens outside your deployment: the owner of the authorization server and the owner of the MCP server each set up their own server to accept workload authorization grants. Only after that does the operator check the server's log, allow hosts in the settings file and restart.